**At what moment is a session's spending limit enforced?**

*I've built plenty of cost guards that poll usage and pull the plug. For Claude Managed Agents sessions created with a budget, when does the platform look at the number, and what does it do?*

The check runs ahead of every model request. The platform compares the session's consumed list cost (its tracked cost so far) with the cap, and if the cap has been reached, it pauses that thread. The session then goes idle with `stop_reason: budget_reached`. It is a pause, not a termination, and raising or removing the budget lets the work continue.

Because this gate sits in front of each model request, setting a budget is the way to enforce a spend limit, in preference to polling usage and interrupting the session yourself.